**A session in agent view turned grey and I never touched it. Does grey mean it crashed with an error?**

Grey isn't the error color. In Claude Code's agent view, the research-preview screen opened with `claude agents`, a task that ended with an error shows red as Failed. Grey is Stopped, and a background session reaches it in one of three ways:

- You stopped it yourself, with `Ctrl+X` or `claude stop`.
- Something outside Claude Code ended its process.
- It ended while the background service was off.

Since you didn't stop this one, the second or third cause applies.